**Why a cached Claude chat carries two markers instead of one**

Cached content doesn't last indefinitely. If a coding assistant's long system prompt goes unused for over 5 minutes, it may drop out of Claude's prompt cache. The multi-turn pattern for the Messages API plans for this: whichever request comes next should put the system message back into the cache. It achieves that by marking two places, the last block of the newest message for the growing history and the system text block itself. Both use the same field, `"cache_control": {"type": "ephemeral"}`, which sets an explicit cache breakpoint.